**Can I get notified when an attestation ends without anyone touching it?**

*Chasing these by hand is getting old. I'd guess it's tied to some expiry date?*

You can alert on it, though the trigger isn't a date. In Security posture, the Claude Compliance API Activity Feed records a `lapsed` action, which you can match in your security information and event management (SIEM) system:

```sql
type == "org_security_control_attestation_updated"
AND action == "lapsed"
```

A `lapsed` activity means that the control's check result or its current value differs from the one the attestation was saved on. It does not mean that the end date, `review_date`, passed. Treat each match as a prompt to review the control that the activity names, and allow for the fact that the activity can come late.